**Can I swap out the lite `report.html` from the claude-api skill for a dashboard of my own? It doesn't show diffs between prompt versions.**

Add to it, don't replace it. In the claude-api skill's eval workflow, anything the deliverable doesn't show gets built as an extra page beside it. With the lite report, a single static page with a per-variant summary, a sortable per-case table and trace links, typical gaps are a chart, a diff shown on the page, or a dashboard. The original deliverable stays in place, and the extra page follows the "Pages beyond `report.html`" part of the skill's `shared/evals/report/SCHEMA.md`. You need to ask for such a page, since the workflow doesn't offer one unprompted.